**`scripts/thumbnail.py`**

`thumbnail.py` in Anthropic's pptx skill writes a labeled grid of every slide, used for picking template layouts.

```bash
python scripts/thumbnail.py template.pptx template-thumbs
```

It prints the files it created: `template-thumbs.jpg`, split into `template-thumbs-N.jpg` past 12 slides. The second argument should always be passed and named after the deck. It defaults to `thumbnails`, so two decks processed in one directory silently overwrite each other's grids. The script accepts only `.pptx`, so a `.potx` must first be copied to a `.pptx` name. The grid serves template analysis only; visual QA needs full-resolution renders.